When a Zoom integration has no real-time requirements, such as batch processing, historical analysis, audit logging, compliance reporting or a backup/recovery system, historical data is enough and live events are unnecessary. For that situation the partner-built Zoom plugin in anthropics/knowledge-work-plugins uses a single skill, `zoom-rest-api`. Its guide titles the approach Pattern 5: REST API + Reports (Historical Data, Not Real Events).